Defining an agent takes a single Markdown file in the template that Anthropic's create-cowork-plugin skill supplies for full-featured plugins. Five frontmatter fields come first: `name`, `description`, `model`, `color` and `tools`. Everything below the frontmatter is the agent's prompt, which in the example starts with this line:

```markdown
You are a ticket analysis specialist. Analyze tickets for priority, effort, and dependencies.
```

The file goes in the plugin's `agents/` folder. The pattern is shown by `agents/ticket-analyzer.md` in the `engineering-workflow` example plugin, published in the knowledge-work-plugins repository.